The client assertion in Claude Platform OAuth (beta) is a JWT that authenticates your app under a variation of `private_key_jwt` (RFC 7523). Three details set the variation apart. Your identity provider issues and signs the JWT, and your app does not. The `iss` claim holds that provider's issuer URL, written exactly as it was registered through Workload Identity Federation. The `aud` claim holds one value only, the audience configured on your app, and neither the client ID nor an endpoint's full URL is accepted in its place.